**Q: How do I get the Claude Code GitHub Action onto my repo, and what access do I need?**

You need admin access to the repository, and then you have two paths to choose from.

Quick setup runs from inside Claude Code. Enter this command at the Claude Code prompt:

```
/install-github-app
```

It sets up the authentication secret and the workflow files for you. It works only with github.com repositories.

Manual setup means doing the work yourself: install the Claude GitHub App, add the authentication secret to the repository, and copy the workflow file in.

Manual setup is no way around the permission requirement, because both paths call for admin access.